**Confirming that a streamed structured response finished**

Before an application acts on schema-shaped data streamed from Claude, it should find out why the response ended. Hitting the token limit or a refusal can cut a response off early, so having received pieces of output doesn't show that the result is complete. The value that answers the question is the stop reason, and in a streamed structured outputs request on the Claude API it is found in the `message_delta` event.